Kwame administers his company's LLM gateway, which sometimes sends nothing for several minutes in the middle of a streamed reply. Developers using Claude Code see those replies aborted. He wants to lengthen the tolerance for silence at the raw data level and leave the other check alone.

Claude Code's stream watchdogs abort a long silent pause, and there is a byte-level one and an event-level one. `CLAUDE_BYTE_STREAM_IDLE_TIMEOUT_MS` sets the timeout, in milliseconds, for the byte-level streaming idle watchdog. He chooses 15 minutes:

```json
{
  "env": {
    "CLAUDE_BYTE_STREAM_IDLE_TIMEOUT_MS": "900000"
  }
}
```

Once set, it takes precedence over `CLAUDE_STREAM_IDLE_TIMEOUT_MS` for that watchdog, while the event-level watchdog is unchanged. Claude Code clamps the value to between 10 seconds and 30 minutes, so anything Kwame enters outside that range is brought within it.